**One command prompts, and a script reads freely**

Yuki supports a lab's Linux workstation that lacks `bubblewrap` and `socat`, so shell commands in Claude Desktop Code sessions run without a sandbox. She sees an approval request when a command names a file outside the project. Yet this command read the same file with no prompt:

```bash
python3 report.py
```

With `blockReadsOutsideWorkingDirectories` set (Claude Desktop 1.46388.1 or later, Claude Code v2.1.257 or later) and no running sandbox, a shell command needs approval in two cases: Claude Code recognizes it as reading outside the working directories, or Claude Code can't analyze its command line. The working directories are the session's folder plus any allowed roots.

Claude Code can't see what a running script or other program reads. A script can therefore read outside those directories unprompted when the session's permission mode or permission rules allow the command.